Coupons that lapsed last month are showing up as "still valid" in a deals aggregator's weekly sweep. The sweep is a dynamic workflow run in Claude Managed Agents (beta): the main agent writes a workflow, and many agents each check a share of the offers. The developer considered giving the agent a shell just to look up today's date.

The cause is that a run's agents don't know the current date or time. One line in the main agent's `system` prompt addresses it:

```text
Take the current time inside the workflow and give the date and time to every agent.
```

Today the workflow can read the clock itself, so this works even for an agent that has no `bash` tool. Two cautions apply: the clock is in UTC, which matters for offers that expire at local midnight, and the API doesn't promise this ability.